**Tropic's 14 Tools for Claude, Compared by Theme**

The Tropic listing in the Claude marketplace offers 14 tools, meaning named functions made available to Claude. Sorting them by the words in their names produces three thematic groups and one tool that stands apart. The grouping below rests on the names alone.

| Theme | Count | Tools |
|---|---|---|
| Price benchmarking | 4 | `run_price_benchmark`, `list_price_benchmarks`, `get_price_benchmark`, `create_manual_benchmark_request` |
| Suppliers, negotiation and insights | 5 | `get_supplier_intelligence`, `list_supplier_products`, `get_negotiation_playbook`, `list_expert_insights`, `list_market_insights` |
| Contracts and redundant spending | 4 | `list_contracts`, `query_contract_documents`, `list_redundant_spend`, `get_redundant_spend` |
| Other | 1 | `get_server_status` |

The largest group, with five tools, is the one for suppliers, negotiation and insights. Two of its names mention a supplier, one mentions a negotiation playbook, and two end in "insights", one for expert insights and one for market insights.

Price benchmarking and contracts with redundant spending have four tools each. The benchmarking group holds the only name that begins with `run_` and the only name that begins with `create_`. The contracts group holds the only name that begins with `query_`, which is `query_contract_documents`, and it splits evenly between two tools named for contracts and two named for redundant spend.

Together the three groups account for 13 tools, and `get_server_status` brings Tropic's total to 14.